Halfway through linking her team's remote MCP server to Claude, a backend engineer named Yuki is stuck on two questions: when do people log in, and how does the server know it's Claude calling?

Both are settings in Claude's custom connector setup. Authentication decides how people connect to the server: "Sign in now," "Sign in when needed," or "No sign in." OAuth client decides how Claude identifies itself to the server's authorization server: "Use Claude's published identity (Recommended)," "Register automatically," or "Use your own OAuth client." If Yuki can't find the OAuth client setting, she should check her first choice, because it doesn't appear when "No sign in" is selected under Authentication. Claude detects authentication settings in the step before these choices, and she can change them if her server needs something different.